An enablement manager publishes a monthly list of Claude token use per employee, and deleted users keep appearing in it. Her script strips them out by hand.

On the Claude API's beta endpoint `GET /v1/organizations/analytics/usage`, `exclude_deleted_users=true` does that filtering. It omits rows whose `actor` is a `user_actor` with `deleted: true`. The parameter defaults to false and requires `group_by[]=actor`. Rows for other actor types, and rows whose `actor` is null, are always kept.

```
GET /v1/organizations/analytics/usage?starting_at=2026-03-01T00:00:00Z&group_by[]=actor&exclude_deleted_users=true&limit=100
```

A page may then contain fewer than `limit` rows, so a short page does not mean the data has ended. Her script should check `has_more` and pass `next_page` as the `page` parameter. The endpoint needs a `read:analytics` API key or an Admin API key; organizations with HIPAA readiness enabled get a 400.